**Q: We sync groups and custom roles into our Claude Enterprise (claude.ai) organization with a script that sends a `ce-user-management` beta header. Do we need to change it?**

No change is forced. The Admin API user-management endpoints for Claude Enterprise (claude.ai) organizations left beta on August 19, 2026. They cover members, invites, groups, and custom roles.

Group and custom-role requests no longer require this header:

```
anthropic-beta: ce-user-management-2026-07-13
```

Requests that still include it are accepted unchanged, so your sync script keeps running as written. You can delete the line during routine cleanup, and any new script that calls the group or custom-role endpoints can leave it out from the start.